To learn quickly whether a linked document is reachable from your Slack channel, put the question to Claude itself. A message like `@Claude can you read the doc I just linked?` brings back one of two answers: a yes, or "that site isn't allowed here." Because an admin decides which sites each channel allows, ask in the channel where you plan to work. This check is the quickest one available with Claude Tag, Claude in a Slack workspace.